**Claude Opus 5.5 reading Sonnet 5.5 and Haiku 5.5 thinking**

Claude Opus 5.5 was observed on 2026-10-14 receiving `thinking` blocks produced by Claude Sonnet 5.5 and by Claude Haiku 5.5. With the history left as it was, the result was `[]`, meaning that nothing was reported. After an edit to the first user message, the blocks were dropped as `prefix_binding_mismatch`, the preserved-thinking finding for a conversation that changed ahead of a replayed block. The outcome was the same for blocks from either model.